**Q: I keep several Anthropic profiles on my laptop, one of them for federation. Which gets written if I log in to Claude Code with Console and skip the API key?**

The keyless Claude Console sign-in, available in Claude Code v2.1.242 or later, stores its OAuth token as an Anthropic profile instead of a stored API key. Claude Code writes the profile named by the `ANTHROPIC_PROFILE` environment variable, or your active profile, or the profile called `default`.

Your federation profile won't be overwritten. If the profile that Claude Code would write is a federation profile, it refuses the sign-in. To choose the target yourself, set `ANTHROPIC_PROFILE` to the name of a non-federation profile before signing in, and also unset `ANTHROPIC_API_KEY`.